The `references/` directory of the clinical-trial-protocol-skill, in Anthropic's life-sciences repository, holds one independent subskill file for each workflow step:

```
references/
├── 00-initialize-intervention.md
├── 01-research-protocols.md
├── 02-protocol-foundation.md
├── 03-protocol-intervention.md
├── 04-protocol-operations.md
└── 05-generate-document.md
```

The first file collects device or drug information, and the second covers clinical trials research and FDA guidance. The next three produce protocol sections 1-6, 7-8 and 9-12 respectively. The last one, `05-generate-document.md`, handles NIH protocol generation.